A salesperson on an equities desk opens a long report on a newly covered stock and wants to jump straight to how it was valued.

If the report follows the initiating-coverage skill in Anthropic's anthropics/financial-services repository, Task 5 (Report Assembly) gives it a set page structure:

- Page 1: Investment Summary, in INITIATING COVERAGE format
- Pages 2-5: investment thesis and risks
- Pages 6-17: Company 101, the company research carried over from Task 1
- Pages 18-30: financial analysis and projections
- Pages 31-40: valuation analysis
- Pages 41-50: appendices

In this layout she would turn to pages 31-40 for valuation, or stay on page 1 for the summary. The layout extends to page 50, while the skill specifies a total length of 30-50 pages with a minimum of 30.